**The `message_delta` stream event**

`message_delta` (`RawMessageDeltaEvent`) is an event in a streaming response from the Claude Messages API. Besides its `type`, it has two fields. The first, `delta`, is an object with `container`, `stop_details`, `stop_reason` and `stop_sequence`, and each of those four can be null. The second, `usage`, is a `MessageDeltaUsage` object that reports billing and rate-limit usage. Note that `usage` sits beside `delta`, not inside it.